The `poll` and `run` actions of `ant beta:worker`, together with the `stats` and `stop` actions of `ant beta:environments:work`, apply to self-hosted environments in Claude Managed Agents. These four commands of `ant`, the Anthropic CLI, drive and monitor the work queue of such an environment.

```
ant beta:worker poll
ant beta:worker run
ant beta:environments:work stats
ant beta:environments:work stop
```

The lines above omit flags; appending `--help` to any of them shows what it accepts. Both resources are beta, as the `beta:` prefix indicates.